**Q: Our ops team thinks "self-hosted sandbox" in Claude Managed Agents just means lending Anthropic some machines while Anthropic still looks after them. Is that right?**

No. In Claude Managed Agents (beta), picking a self-hosted sandbox puts you in charge of the worker hosts. The worker is the program you run that executes the agent's bash and file tool calls on your machines. Four duties come with that role: hardening the sandbox image, controlling outbound network traffic (egress), storing and rotating the environment key the worker authenticates with, and keeping sessions isolated from one another. On Claude Platform on AWS and Claude Models on Google Cloud (Anthropic managed), the worker uses the platform's credentials in place of an environment key. A cloud environment leaves you nothing to host.